Task polling, multi-round-trip requests, stateless operation, and request association all rest on transport and message-flow semantics in the Model Context Protocol (MCP). That dependency connects the work of the MCP Agents Interest Group to another group, even though wire formats and session mechanics lie outside its own scope. The owner of those transport topics, named as a related group in the Agents charter, is the Transports WG (Working Group).